**Q: 400 from create environment. Always a malformed body?**

Not necessarily. The Claude API's beta Create Environment endpoint (`POST /v1/environments`) has two endpoint-specific error codes that come with HTTP status 400:

- `claude_code_key_creator_not_member`
- `organization_on_hold`

Either one shows up in the response body as the value of `error.details.error_code`, so look at that field before you start rewriting your request. The endpoint can also return the general HTTP errors that any API method can return, which means not every failure carries one of these two values. The endpoint's third specific code, `environment_create_disabled`, uses status 403 instead of 400 and means Anthropic has turned off environment creation for the organization.